`pending` and `running` are the two `status` values of a dream that has not yet ended. In Claude Managed Agents, a dream is a research-preview asynchronous job on the Claude API that turns a memory store and past session transcripts into a new, reorganized memory store. The value `pending` means the dream was created successfully and sits in the queue. The value `running` means the pipeline is processing, and the dream's `usage` field (`Usage` in C# and Go) updates as that work progresses.